**Q: I was hoping to pass an empty `initial_events` list to `anthropic_beta_deployment` and fill it in later. An empty list is fine, isn't it? And what does the environment ID actually control?**

An empty list is not allowed. In the Anthropic Terraform provider's `anthropic_beta_deployment` resource, `initial_events` is required and must hold at least 1 event and at most 50. These are the events sent to each session immediately after the session is created. The `environment_id` argument is also required. It is the ID of the `environment` that defines the container configuration for sessions created from the deployment. A deployment is a configured instance of an agent, so the environment sets up the container for its sessions, and the initial events are what each session receives at the start.